**The `events/` and `notifications/events/` prefixes in MCP**

`events/` and `notifications/events/` are two name prefixes that SEP-3415 sets aside for the Events extension of the Model Context Protocol (MCP). The first covers JSON-RPC methods, such as `events/list`, `events/poll`, `events/stream`, `events/subscribe` and `events/unsubscribe`. The second covers notifications, such as `notifications/events/list_changed`. SEP-3415 was created on 2026-10-05 and has Final status, so it records the design as accepted. Later protocol changes appear in the current MCP specification and its changelog.